`create_stream()`, `accumulate()`, `try_next()`, `text_delta()` and `final_message()` together form the streaming pattern of the Claude API Rust SDK. The first two open a stream that also builds the final message, `try_next()` fetches each event, `text_delta()` extracts any new text for printing, and `final_message()` returns the complete message.

```rust
use std::io::Write;

let mut stream = client.messages().create_stream(params).accumulate().await?;
while let Some(event) = stream.try_next().await? {
    if let Some(text) = event.text_delta() {
        print!("{text}");
        std::io::stdout().flush()?;
    }
}
let message = stream.final_message().await?;
```